Noor, a platform engineer, runs a script to adjust how Claude is configured in her company's Slack. The key has both scopes and the IDs are correct, but one change is refused with `compliance_configuration_restricted`. She starts hunting for a typo in her JSON.

The code points somewhere else. In the Claude Tag API, the beta API through which Claude Enterprise organizations manage Claude in Slack channels and workspaces, this value in `error.details.error_code` means that the organization can't make the requested change. One example of a reason is that the organization uses zero data retention.

Noor can tell it apart from codes that ask her to fix the request: `api_key_scope_missing` calls for a key with the right scope, and a code starting with `slack_channel_set_up_` calls for corrected settings and a second attempt.